**Which Helm chart goes first when upgrading self-hosted Claude Managed Agents on Kubernetes?**

*I'm writing pipeline stages and need the dependency order.*

The server chart, `kubernetes/server/chart`, goes first. Upgrading it brings in the new release, which migrates the database and then starts the server. The sandbox chart, `kubernetes/chart`, follows only after that first `helm upgrade` has succeeded, so make the second stage conditional on the first. Upgrading the sandbox chart starts the dispatcher again. The dispatcher is the component that manages sandboxes, and it is scaled down earlier in the maintenance window.

There is one more step for anyone who reaches the server through `kubectl port-forward`: restart that command once the charts are upgraded.